**Q: I set `browserFallback` in Claude Desktop on 3P, closed the Windows account picker, and no browser appeared. Is this a bug?**

That's the expected behavior. The `browserFallback` setting lets Claude Desktop on 3P switch from the OS identity broker (the operating system's own Microsoft Entra sign-in component) to the browser when the broker is missing, reports a fault, or can't use your `issuer`. A user canceling the brokered sign-in isn't one of those cases. The browser also stays closed if the user lets the sign-in time out or is offline.

Check which feature you're signing in to as well. The fallback exists for sign-ins that use `inferenceGatewayOidc` or `inferenceIdpOidc`, on Claude Desktop 19.28495.1 or later. Microsoft Foundry and Workforce Identity sign-in have no browser fallback.